A security analyst at a manufacturer has been handed a new AI vendor to review and wants a list of the controls on offer before she schedules a call.

Anthropic's Claude enterprise solutions page gives that list under "Made to pass security review": single sign-on (SSO/SAML) and domain capture; SOC 2, ISO 27001, GDPR and CCPA compliance; usage analytics and reporting; directory sync (SCIM); spend controls; data retention controls; a Compliance API; a HIPAA-ready offering; audit logs and OpenTelemetry monitoring; and role-based access control.

One footnote affects her review. Data retention controls and audit logs are currently available on Claude Enterprise only, Anthropic's plan for deploying Claude to a workforce, so she should mark those two items with that condition.